When a tool's description or schema changes while a Claude API conversation is under way, resending it under the same name breaks earlier `thinking` blocks on preserved-thinking models such as Claude Haiku 5.5. Two options need no beta: freeze the definition exactly as first sent until the conversation ends, living with outdated text, or give the revised tool a different name. Updating the definition under its existing name without editing sent content is possible only by putting it in a `tool_addition` under the `inline-tools-2026-09-15` beta.